**Q: I'm porting my result-building code from `computer_20251124` to the computer use toolset. Can I reuse it untouched?**

Not quite. With `computer_toolset_20260801`, Claude's calls go to member tools such as `screenshot` and `left_click`, and each call carries `"toolset_name": "computer"`. You echo that back: every `tool_result` answering a member call needs the same field.

```json
"toolset_name": "computer"
```

Put it in a shared helper so that no action is missed. Check the content types too. These results may contain only `text` and `image` content, so remove any other kind of block that your old code placed in a result.